**A web console for a desktop app that runs on a company's own cloud**

Priya runs IT for a logistics firm whose staff use Claude Desktop with model requests sent through the firm's cloud provider. She has heard that there is now a browser-based place to administer the app, and she wants to know whether it is real and how settled it is.

It is real, and it was released as a beta. On September 8, 2026, Anthropic announced that admins of Claude Desktop on third-party clouds, such as Amazon Bedrock, Google Cloud, or Microsoft Foundry, can manage the app from the Enterprise Admin Console. The console is a web console and its use is optional, so Priya can adopt it or leave it aside. To try it, she would ask her Anthropic representative and then sign in at claude.ai/admin-settings.